Two widgets are planned for a crossword-generator studio's internal Python dashboard. One shows the company-wide traffic ceilings for a chosen Claude model, and the other shows the ceilings for the puzzle team's workspace. The developer assumed one function signature would serve both.

The Claude Platform Admin API has two rate limit lists in the Python SDK, and their arguments differ. The organization list takes `model` and `group_type`, while the workspace list takes the workspace's ID:

```python
org_limits = client.beta.organization.rate_limits.list(model=..., group_type=...)
workspace_limits = client.beta.organization.workspaces.rate_limits.list(workspace_id)
```

Both results are paginated, and iterating over a Python list result fetches further pages automatically. One name needs care on API version `2026-10-21`: the `group_type` query parameter is unchanged, but the response field `group_type` is gone without any error, so the widgets read `group.type`.